**The server's per-minute limit: stop or retry**

The per-minute limit in Claude Managed Agents (beta) restricts how much all of an organization's sessions do each minute. A thread that meets it stops, and its own stream gets a `session.error` whose message names a rate limit. The fix is to wait a minute and then ask the agent to continue. Async tools are the exception: a tool call that meets this limit is retried by the server instead.